When a whole organization should have the same skill in the Claude apps, an Owner can deploy it across the organization. This applies to the Claude Team and Enterprise plans, and the Owner is the role that does the deployment. Skills that arrive this way are distinct from the ones Anthropic pre-builds, the ones partners supply, and the ones people create for themselves. Their name is organization-provisioned skills.